**Why a skill didn't migrate to Claude Enterprise**

A skill that exceeds roughly 10 MB or 200 files is left behind when Claude Desktop moves from a cloud provider to Claude Enterprise. The same is true of a skill that includes plugin components or whose header can't be read. If no skills arrived at all, and user-uploaded plugins are missing too, the thing to check is an administrator step: both migrate only after the administrator has turned on the skills settings.